Clicks keep arriving at an online language school, yet sign-ups have stayed flat. Its growth manager cannot tell whether visitors leave partway through or whether another channel is being given credit for the sign-ups that do happen.

The Adspirer Marketing Analytics plugin for Claude has a skill for this question, `adspirer-analytics-attribution`. Attribution is the matter of which channel gets credit for a conversion, and the conversion funnel is the series of steps leading up to it. Adspirer's listing says the skill diagnoses both across channels and names three things it looks at: where conversions are credited, where the funnel drops and why ads may not convert. The listing says to use it when the user asks why ads are not converting, which is what the manager would put to Claude. Like the rest of the plugin, the skill is read-only.